Not every company that serves Claude to end customers through Amazon Bedrock can simply submit an application to offer Enterprise Frontier Safeguards (EFS). Its account teams at Anthropic and at AWS grant permission to apply beforehand. The person doing the setup also checks two things: that the installed AWS CLI is 2.42.0 or newer, and that an Organization Admin of the Anthropic organization is signed in to the `ant` CLI. These are among the prerequisites for becoming an EFS platform.